Organizations in Claude for Government, the groups of users who share seats and policies, can be as few or as many as the agency's structure calls for. The whole agency can run as a single organization, or there can be one per bureau, office, or program. Any of three needs justifies creating more: separate billing accounts so that one group's usage never draws down another group's balance, separate usage reporting for each bureau or program, or different product settings, seat tiers, or access rules for different parts of the agency.